**CITE-seq and the totalVI model**

CITE-seq measures two things in the same experiment. One is the transcriptome, captured by single-cell RNA sequencing (scRNA-seq). The other is a set of protein surface markers, read out as antibody-derived tags, abbreviated ADT. Each cell therefore carries an RNA profile and a protein profile.

Anthropic's knowledge-work-plugins repository on GitHub contains a Bio-Research plugin, and that plugin's scvi-tools skill includes a reference file named `citeseq_totalvi.md`. The file covers multi-modal analysis of CITE-seq data (RNA plus surface proteins) with totalVI, a model that treats the two modalities jointly. It lists four purposes for the joint model: integrating across batches, denoising the protein signal, learning a joint latent representation, and enabling cross-modal imputation.

Two of these purposes correspond to specific outputs of a trained totalVI model, called `model` below. The joint latent representation comes from `model.get_latent_representation()`. The reference saves it in `adata.obsm["X_totalVI"]` and builds the neighbor graph, the UMAP embedding and the Leiden clusters on it, using scanpy imported as `sc`:

```python
adata.obsm["X_totalVI"] = model.get_latent_representation()
sc.pp.neighbors(adata, use_rep="X_totalVI")
sc.tl.umap(adata)
sc.tl.leiden(adata, resolution=1.0)
```

Denoising, which removes background noise from the protein measurements, comes from `get_normalized_expression`. That method returns two values, and the denoised protein matrix is the second:

```python
_, protein_denoised = model.get_normalized_expression(return_mean=True)
adata.obsm["protein_denoised"] = protein_denoised
```

An optional `transform_batch` argument normalizes the values to one named batch.